**Two reporting APIs: which one answers which question?**

*I see both a Usage and Cost Analytics API and a legacy Usage and Cost API. For Claude Managed Agents sessions, how do I choose?*

Choose by the breakdown that you need, since session usage from Managed Agents (beta) appears in both.

| Question | API | Group by |
| --- | --- | --- |
| How much did each agent use? | Usage and Cost Analytics API | `agent_id` |
| How much did each session use? | Usage and Cost Analytics API | `session_id` |
| Which account is it reported under? | Legacy Usage and Cost API, usage report | `account_id` or `service_account_id` |

In the legacy report, `account_id` identifies the member who started a session, and `service_account_id` identifies an Anthropic-managed service account.